**Worked example: giving a Claude assistant access to an outside project tracker**

Tomás maintains an assistant built on the Claude API. Its users keep asking about tasks that live in a project tracker run by another company. Suppose that company has deployed a remote MCP server, meaning a server that gives remote access to its service and tools through the MCP protocol. Servers of this kind widen what developers and end users can do, which is the gain Tomás is after.

**Choosing the feature.** He needs a way to join Claude to a server that someone else operates. The Claude API provides the MCP connector API for that purpose.

**Checking the server.** The tracker's server is a third-party service that Anthropic does not own, operate or endorse. Tomás reads its security practices and terms and decides that he trusts it before going further.

**Making the connection.** He works through three steps in order:

1. He studies the documentation for the tracker's server itself.
2. He makes sure he has the authentication credentials that are necessary.
3. He follows the connection instructions that the tracker company provides for its server.

**Predicting what happens next.** A teammate asks whether the tracker's tools will be triggered in some special way because they are remote. Tomás answers that they will not: once the server is connected, its tools have the same triggering behavior as every other tool Claude can use, including the ones the assistant already had.